**If I only have the post-hoc analyzer's analysis.json from skill-creator, can I tell which skill won the comparison and why?**

Yes, the `comparison_summary` object records it. In the skill-creator plugin from anthropics/claude-plugins-official, this part of `analysis.json` has four fields. The `winner` field holds a label such as "A". The fields `winner_skill` and `loser_skill` give the paths to the winning skill and the losing skill. The last one, `comparator_reasoning`, is a brief summary of why the comparator chose the winner. The schema's sample reads:

```json
{
  "comparison_summary": {
    "winner": "A",
    "winner_skill": "path/to/winner/skill",
    "loser_skill": "path/to/loser/skill",
    "comparator_reasoning": "Brief summary of why comparator chose winner"
  }
}
```